**Branching on group membership in a Python Inference hooks server**

Knowing that a user has no groups differs from not knowing their groups, and a Claude Enterprise Inference hooks server must keep the two apart. With the parsed request body in `frame`:

```python
groups = frame["actor"].get("groups")
if groups is None:
    case = "unknown"      # apply the default policy
elif not groups:
    case = "no groups"
else:
    case = [g["name"] for g in groups]
```

The first branch covers both null and a missing key, the second an empty list, and the third a list of objects that each name a group. These are the three cases of `actor.groups`.